To learn how to test a prompt for Claude, a developer can study how to generate test datasets, run an evaluation, and grade with either a model or code. Claude Academy teaches these topics, along with a typical evaluation workflow, in the course "Claude with Google Cloud's Vertex AI". The module that holds these lessons is called "Prompt evaluation".